**Q: A teammate's notes on cutting our Claude app's cost are full of "cell", "incumbent" and "c\*". Can someone translate?**

Those terms come from the eval-driven search for a cheaper Claude configuration at equal or better quality. The search lays out a grid, and each cell is one model tier run at one effort level. The quality floor is the eval score a cell has to clear. The incumbent is whichever cell most recently cleared that floor and was promoted, and c* is its cost. After an incumbent exists, c* acts as the bar for spending: a later cell is probed only if its projected cost comes in under c*. When a cheaper cell passes and is promoted, it becomes the new incumbent and c* moves down to its cost.